**Checking out only part of a monorepo in a Claude Code worktree**

In a large monorepo, a task may involve only a few directories. Claude Code gained a way to limit a `claude --worktree` checkout to the directories a user needs, relying on git sparse-checkout to do so. That capability shipped on March 14, 2026 in release 2.1.76, and the setting that controls it is `worktree.sparsePaths`.